Ravi, a junior designer at an agency on a Claude Enterprise plan, has a file of packaged skills and commands from a contractor he trusts. He opens the plugins page at claude.ai/customize/plugins, selects **Add**, and finds no option for putting his file in.

The file is a Claude plugin, and the missing menu item is **Upload plugin**. On Team and Enterprise plans, an Owner controls plugins for the organization. The Owner decides which plugin sources members see, including which Anthropic sources the organization includes, and whether members can add their own plugins.

Ravi's next step is to ask an Owner whether members can add their own. If the Owner allows it and the menu shows **Upload plugin**, he selects it, chooses his `.zip` or `.plugin` file, and selects **Upload**.